Clarify priorities, curriculum branching, grade-band structures, section structure, non-negotiables and the content of each page all live in a per-subject reference file, for example `references/science.md`. Because that file carries the full instructions for its subject, reading it is required, and writing a lesson before doing so is labeled a critical failure. The rule comes from `k12-lesson-plan-creation`, Anthropic's skill for building K-12 lessons from scratch.